**Compose secrets and the MCP Inspector key file's owner**

Compose secrets, when Swarm is not in use, are bind mounts that keep the host file's owner and mode. For the MCP Inspector container, which runs as uid `1000`, this means that the `0600` file holding the key for its secrets store must be owned by uid `1000`. On a Linux host where the user's uid is different, change the owner and leave the mode as strict as it is:

```bash
sudo chown 1000 ~/.config/mcp-inspector/secret-key
```